PubMed is a plugin in the Claude marketplace on claude.com. Its listing describes it in a single line: "PubMed MCP server for searching biomedical literature and research articles." According to that description, the plugin takes the form of an MCP server, and its job is search. The material it searches is of two named kinds, biomedical literature and research articles.